Access Transparency reports, through the Compliance API, when Anthropic personnel access your data. Its scope is limited to what the feature covers, and on Claude Platform it holds no record for data kept in customer-owned storage, the bucket in your own cloud account that Enterprise Frontier Safeguards (EFS, in beta) uses. Two timings matter. Recording begins within 2 hours after the feature turns on. Each event then reaches your Activity Feed within 2 business days of the access that it describes.